**Briefing: Federation's session at Code w/ Claude 2026**

The Code w/ Claude 2026 program lists a session titled "The 1% problem: How domain expertise + Claude let a 2-person team hit #1 on a global classification benchmark." Its presenter is the CEO and founder of Federation.

*The result.* According to the session description, a 2-person team hit #1 on Alibaba's global HS classification benchmark. The description places that benchmark in the field of trade compliance and says the team's work was built on Claude. In the session, Federation's CEO and founder shares how the team reached that rank.

*The setting.* Two characteristics of trade compliance are put forward in the description. The first concerns the price of error: it is a field where "one wrong answer costs millions." The second concerns competitive advantage: domain expertise, in the description's wording, "creates a moat foundation models alone can't cross." Both statements are the session's own framing of the field.

*The combination.* The title credits two ingredients for the first-place finish, domain expertise and Claude. The description's claim about the moat is limited to foundation models alone, while the team's result is attributed to expertise and Claude together.

*Elsewhere on the agenda.* The schedule published with Federation's session also includes a Builder stage talk on domain experts, "What happens when domain experts can finally build," by Jason Tangen of the University of Queensland, from 10:00 to 10:30.